A nightly job at a crop-advisory platform needs to enroll new farm cooperatives with no person signed in, and the same backend later sends the cooperatives' questions to Claude.

For a workload like this on Claude Platform, the credential for Enterprise Frontier Safeguards (EFS) onboarding calls is a Workload Identity Federation token with the `workspace:developer` scope. Onboarding calls are the user profile and eligibility list calls that onboard a customer, and a credential for any workspace in the organization carrying customers' traffic is enough for them.

Messages API requests need more care, because each goes through the workspace its credential acts on. If the federation rule covers more than one workspace, the backend sets `workspace_id` in the federation token exchange to choose the one with EFS. A request through the wrong workspace can succeed without EFS, so an error won't necessarily reveal the mistake.